Zero Data Retention (ZDR) is one example of a restricted compliance configuration that Claude Tag can't run under. When the Claude organization paired with a Slack workspace has such a configuration, users see "Claude in Slack is not available for your organization" or "Claude isn't available for organizations with restricted compliance settings." There is no setting that lifts the restriction, so the step to take is contacting your account team.